Lloyd, the members-only Claude marketplace plugin from The L Suite, gives access to several kinds of community material. The L Suite lists the following as included:

- 2,000+ annual discussion threads
- 300+ playbooks
- 3,000 shared documents/artifacts
- 2,000+ hours of video content
- 10,000 unbiased pieces of outside counsel and vendor feedback

These counts, along with the description of the feedback as unbiased, are The L Suite's own claims.